# Worked example: revising a column spec in the anthropics/healthcare fraud-detection skill

Suppose a maintainer of the fraud-detection skill in Anthropic's anthropics/healthcare repository changes the column spec for the `ptp` reference table. The files are already cached, so only the load into DuckDB has to be repeated.

The other settings exist for specific reasons. The `ptp` source is tab-delimited and opens with a 6-row banner header, which explains `skip:6` and `delim:'\t'`. It arrives as 4 files, two named `.TXT` and two `.txt`, which explains the glob:

```
glob:"*.[tT][xX][tT]"
opts:{skip:6, delim:'\t', columns:{…}}
```

The ingest is attached only to f4, the fourth file, so that it runs with all parts present.

After editing `columns`, the maintainer runs `fetch-reference.js` with `--ingest-only`. That flag is intended for a changed `read_csv` option or column spec: fetch and unzip are skipped, and preprocess and ingest run again over the cached files.

An edit to `mue` would follow the same course. Its first row is a multi-line quoted AMA copyright cell in Latin-1, and its row 2 header has a newline embedded in `"HCPCS/\nCPT Code"`. It is read with `skip:2, encoding:'latin-1', strict_mode:false` and explicit columns, and a `select` extracts the `mai` integer from text like `"2 Date of Service Edit: …"`.

For a new source, the skill's `scripts/CLAUDE.md` steers away from long option lists. A clean header calls for just `ingest:{table, glob}`. A messy file should preferably get a `preprocess` step that emits a clean CSV, because that CSV is greppable and the ingest stays uniform.